**What the Batch API saves on Claude Sonnet 5.6**

*Our nightly job sends about 3 million input tokens and gets about 500,000 tokens back. Someone told me the batch discount only covers input. What would we pay on Sonnet 5.6?*

The discount covers both directions: Batch API requests on Claude Sonnet 5.6 are 50% off for input and for output.

Base prices for the model are $2 per million input tokens and $10 per million output tokens. At those rates, your 3 million input tokens cost $6 and your 500,000 output tokens cost $5, for a total of $11 per night. Sent through the Batch API, the same job costs $3 for input and $2.50 for output, which comes to $5.50.